A security manager at a regional logistics firm is planning her team's tooling for the coming year. She has heard that Anthropic offers security teams a route to stronger cyber help from Claude, and she wants to know whether it is one offer for everyone or several. The answer is the Cyber Verification Program, which serves qualifying security professionals. On October 6, 2026, Anthropic announced that it had expanded the program to three access tiers: Defense Access, Red Team Access and Specialized Access. Security teams apply for access, and one step of the application asks which level they need. Before filling it in, she has to decide which of the three tiers matches the work her team does.